# Which user profile field should hold this data?

A user profile in the Claude API records a customer that a platform serves. The beta endpoint `POST /v1/user_profiles` offers several optional places for identifying data, and each suits a different kind of value.

| You have | Send it in | Limits |
|---|---|---|
| The real-world name of the person or company | top-level `name` | 1 to 255 characters |
| A hash of the name | `external_user_details.name_hash` | 1 to 255 characters |
| A hash of the email address | `external_user_details.email_hash` | 1 to 255 characters |
| Your own key for the customer | `external_user_details.reference_id` | 1 to 255 characters |
| Other labels | top-level `metadata` | 16 keys at most |

**Names.** No profile type requires `name`. If the profile has `access_type` `passthrough`, meaning you resell Claude access to a company, use that company's name where you know it.

**Hashes.** The platform computes `name_hash` and `email_hash` before sending them. The hash function is the platform's choice, since Anthropic does not prescribe one and treats the results as opaque strings.

**Your own identifier.** A typical `reference_id` is the key of the end-user's row in your database. Anthropic does not interpret it. Uniqueness is not enforced either, so do not count on the API to stop two profiles from sharing a reference.

**Free-form data.** `metadata` takes key-value pairs. A key can be up to 64 characters and a value up to 512. Every value must be a non-empty string, which means a count goes in as `"25"` and not as a number.

One condition affects the three `external_user_details` rows: that object is not accepted under the legacy `user-profiles-2026-03-24` and `user-profiles-2026-08-18` beta headers.